To keep fixes moving without manual copying, a confirmed critical issue can become a tracked ticket. That step is handled by the remediation tickets feature of Rubrik Code Guardian, the Claude-powered AI code security service for security and engineering teams, as its listing on the Claude Marketplace describes. The ticketing covers issues that have been confirmed as critical.